**Q: Service account endpoints for Claude workspaces want some special token. Where does it come from?**

The five service account workspace member endpoints in the Claude Workspaces API (list, create, get, update and delete) all require an OAuth access token with the `org:admin` scope. The token has two possible origins. One is logging in with this command:

```
ant auth login --scope org:admin
```

The other is a workload identity federation (WIF) rule, which Anthropic covers in its guide "Manage WIF with the Admin API." An Admin API key cannot stand in for the token: none of the five endpoints under `/v1/organizations/workspaces/{workspace_id}/service_accounts` accepts Admin API keys.